**Q: The title says "thousands of tools". Does the embeddings tool search cookbook show a run at that size, so I can skip my own testing?**

It doesn't show one. The Claude Cookbook recipe "Tool search with embeddings" (November 24, 2025) demonstrates the pattern with a small set of tools for clarity, and its Python example conversations use mock tool responses. It states that the same approach, a single `tool_search` tool backed by client-side semantic embeddings, scales to libraries with hundreds or thousands of tools.

Testing at that size is left to you. Among its next steps, the recipe suggests scaling to larger libraries by testing with hundreds or thousands of tools to see how the pattern performs at production scale.